**`claude.project.id`**

`claude.project.id` is an attribute in the OpenTelemetry export of Claude Desktop on third-party (3P), available in Claude Desktop 20.12914.0 or later. It holds the project's ID. The attribute appears on the telemetry of a chat or task in a project, and on the telemetry of a Code session in a project's folder on the user's computer. Summing the `claude_code.cost.usage` metric by `claude.project.id` shows what each project costs.